**A HIPAA requirement and private MCP servers**

Where HIPAA eligibility is a condition of a workload, it matters how Claude reaches that workload's Model Context Protocol (MCP) servers. One route, an outbound-only connection from the private network that exposes each server under a tunnel hostname, falls outside HIPAA eligibility. That route is MCP tunnels on Claude Platform, available as a research preview from the Messages API and Claude Managed Agents, and its HIPAA status reads "Not eligible."